There's no undo after a risk flag is cleared from an agent session in self-hosted Claude Managed Agents. Every member of the workspace stops seeing the flag, and it stays off unless a later risk detection review flags the session again. People with the `developer` or `user` role can't clear flags, since only an `admin` can. The control that does this is labeled **Dismiss session**.